Seven tools dealing with tasks, templates and email drafts belong to a single outreach plugin for Claude:

- Tasks: `create_task`, `delete_task`, `execute_task_action`
- Templates: `create_template`, `delete_template`
- Email drafts: `create_email_draft`, `get_email_draft`

The plugin that lists them is Seamless, found in the claude.com marketplace under the tagline "Find leads and automate outreach" and pitched at B2B companies as running a sales pipeline inside Claude.